**Q: I really like the clean look of the minimal caption preset in QuickDesign, but I also love how words pop up one at a time in short videos. Should I just combine the two?**

The QuickDesign skill for Claude, published in the anthropics/claude-plugins-community repository, advises against it. Passing `--words-per-line 1` together with `--style minimal` on `quickdesign video subtitle` defeats the purpose of that preset. `minimal` is meant for editorial, brand-ad and professional content and shows 8 words per line with animation off. One word at a time is a `tiktok` style choice, and that preset already uses 1 word per line:

```bash
quickdesign video subtitle ./final.mp4 \
  --style tiktok \
  -o ./final-subbed.mp4 --wait
```